**Q: Newbie question, sorry! I have a workspace ID for the Anthropic managed version of Claude on Google Cloud. Where do I put it in a PHP project, and do I need anything else installed?**

You have two places to choose from. The first is the constructor of the Anthropic PHP SDK's client for Claude Models on Google Cloud (Anthropic managed):

```php
$client = new Anthropic\GoogleCloud\Client(workspaceId: $workspaceId);
```

The second is the environment variable `ANTHROPIC_GOOGLE_CLOUD_WORKSPACE_ID`, which you can set instead of passing `workspaceId`.

You do need one more package: `Anthropic\GoogleCloud\Client` requires `google/auth` as a soft dependency, so install it alongside the SDK. Keep in mind that this client is in beta.